**Fields of `text_editor_code_execution_tool_result_error`**

`text_editor_code_execution_tool_result_error` is the error content of a `text_editor_code_execution_tool_result` block in the Claude API's beta Messages API. Its required `error_code` is `invalid_tool_input`, `unavailable`, `too_many_requests`, `execution_time_exceeded` or `file_not_found`. The object also accepts `error_message`, an optional string that may be null, in addition to the code.

```json
{
  "type": "text_editor_code_execution_tool_result_error",
  "error_code": "file_not_found",
  "error_message": null
}
```